**My cost request with a Claude for Government tenant usage key fails with a 400 because one organization is excluded. Can I just skip that one?**

Yes, in two ways. A tenant usage key (beta) reads usage and estimated cost across organizations through the Analytics API, and any request covering an excluded organization, one whose own Config settings keep it out of these keys, returns a 400 error.

The first option is to add `allow_excluded_organizations=true`, which reads the other organizations. The second is to list the organizations you want in `organization_ids[]`.

Be careful with the list approach. Any organization you don't name, such as one created later, is left out of the response with no error, so a fixed list can silently miss new organizations.